A contributor reviewing how Claude produces leveled lesson files assumes it must first read the rendering code to learn what that code does. She checks whether the instructions direct it there.

They direct it away. The `k12-lesson-differentiation` skill in Anthropic's `anthropics/k12-teacher-skills` repository states in bold on its Word path: "Do not open, cat, head, or grep the renderer scripts". The rule covers everything in `scripts/`. The stated reason is that the Word-path instructions fully specify the scripts' behavior.

Claude still runs the renderer:

```bash
bash scripts/render_all.sh differentiation.json "$OUTPUT_DIR"
```

To learn how the renderer reads headings, tables, writing space and print-safety, Claude reads the "Word path only" part of `references/differentiation-json.md`. If the script errors, the prescribed step is to fix `differentiation.json`, the input file, and rerun.